A colleague reviewing a recipe-scaling app asks in chat whether exporting traces has one retention status across the whole app. Half of the app makes single calls to Claude, and the other half runs longer agent sessions.

The status follows the feature. OpenTelemetry API tracing, which exports spans of Claude API activity to an endpoint you choose, is eligible for zero data retention (ZDR), with `/v1/messages` as the applicable endpoint and with restrictions that apply to Covered Models. A span has the same ZDR eligibility as the feature that produced it. Spans from the app's Messages API calls fall under that eligibility. Claude Managed Agents isn't eligible for ZDR, so spans from the agent sessions aren't either, although tracing is available for them. Once delivered, spans are kept by the receiving service under its own retention and access controls.